A print shop's preflight tool shows a running clock for each stage of a bulk file check. The developer added a timer that force-stops clocks after an hour, worried that a failed job would leave one ticking.

Claude Managed Agents (beta) gives a guarantee for dynamic workflow runs: every phase that starts also ends. A phase still open when the run ends receives its `workflow_run.phase_ended` before the run's `workflow_run.status_ended`, so stopping each clock on `phase_ended` is enough while the session is live.

One case needs extra handling. After the session is archived, neither event arrives on the stream. They can still be read by listing the session's events, where a `types[]` filter can be set to `workflow_run.phase_ended` and `workflow_run.status_ended`. The tool can replace its timer with that lookup for archived sessions. A stopped clock shows the phase closed, not that its work finished.